**Getting root cause analysis and solutions through Claude**

Root cause analysis can be generated by triggering a Seer Issue Fix run, and solutions can be retrieved as well, through a connector in the Claude marketplace. The same connector, by its listing's account, reaches Sentry Issue and Error details, sets up new projects, and answers queries for project information. All of these abilities are claimed for the Sentry connector on claude.com.